The combination of status `idle` and `stop_reason: budget_reached` describes a Claude Managed Agents session whose list cost, meaning its consumption priced at public list rates, has reached the session budget set when it was created. From that point the platform issues no new model requests for the session. The state is a pause: the session has not moved to `terminated`, and both its conversation history and its sandbox are preserved.